Falling back to `SystemLanguageModel` for one turn, queuing the request and showing a retry option are common responses when the Claude API is busy. A Swift app using the beta Claude for Foundation Models package on Apple's OS 27 betas detects the situation through one error case, since HTTP 529 (overloaded) and HTTP 429 (rate limit) each surface as `LanguageModelError.rateLimited`. Exceeding the configured timeout is reported separately, as `LanguageModelError.timeout`.